**Code review: capability object for an MCP 2026-07-28 server**

A pull request proposes this `ServerCapabilities` object, the Model Context Protocol (MCP) type in which a server states what it supports. According to the description, the server supports the Tasks extension, sends no log messages, and lets clients subscribe to updates of single resources without reporting changes to the resource list.

```json
{
  "logging": {},
  "resources": { "subscribe": true, "listChanged": true },
  "extensions": { "tasks": {} }
}
```

**Comment on `logging`.** Presence of this field tells clients that the server supports sending them log messages, which this server does not do, so remove it. The shape `{ "logging": {} }` is the valid minimum form, but the capability is deprecated as of protocol version 2026-07-28 under SEP-2577. It stays in the specification for at least twelve months.

**Comment on `resources`.** The two booleans can be declared separately. Setting both claims support for all resource notifications. This server handles individual resource updates only, so keep `subscribe` alone. A server in the opposite position would keep only `listChanged`.

**Comment on `extensions`.** Keys are extension identifiers, and they MUST follow the `_meta` key naming rules, with a prefix that is mandatory. The bare key `tasks` lacks one. The Tasks identifier is `io.modelcontextprotocol/tasks`. The empty value is correct: values are per-extension settings objects, and `{}` signals support with no settings.

Suggested replacement:

```json
{
  "resources": { "subscribe": true },
  "extensions": { "io.modelcontextprotocol/tasks": {} }
}
```